The trade-study-report skill, part of Anthropic's Claude for Manufacturing plugin, is built around a trade-study matrix with four parts. Criteria are what matters in the design, such as cost, mass, manufacturability, lead time, stiffness, thermal performance and serviceability. Weights say how much each criterion matters and are usually percentages summing to 100. Options are the candidate designs, often the variants produced by `design-space-explore`, another skill in the plugin. Scores rate each option against each criterion.